# Inventory: what travels with a request to a fallback model

Server-side fallback is a beta of the Claude API that reruns a refused request on a model chosen through the `fallbacks` field. Every rerun, called an attempt, begins with the original request plus its own entry and borrows nothing from earlier attempts. The table shows what reaches it.

| Item | Travels? | Detail |
| --- | --- | --- |
| `messages`, `system`, `tools`, `tool_choice` | Yes | Unchanged |
| `service_tier` | Yes | The request's tier serves every attempt |
| Server tools, MCP connector, advisor tool | Yes | The fallback model may call them |
| Compaction, context editing | Yes | A declined summary gets no fallback |
| Structured outputs format | Usually | See below |
| Prompt cache | No | Each cache belongs to one model |
| Images from MCP tools | No | Dropped silently after the takeover |
| `fallbacks` itself | No | Model calls made by your tools aren't covered |

The output cap restarts as well. `max_tokens` bounds a single attempt's output, which means a stream's combined output may run past that number.

Whether the format survives depends on the beta header. With `server-side-fallback-2026-07-01`, an entry's `output_config` is merged into the request's one field at a time, and the format is removed only by an explicit `null`, as here:

```json
{"model": "<fallback model>", "output_config": {"format": null}}
```

A `null` `output_config` has the same effect. With `server-side-fallback-2026-06-01`, the entry's `output_config` takes the place of the whole object, so one that lacks `format` removes the format.